**Can I switch our EFS encryption key on my own?**

*We run Enterprise Frontier Safeguards on Google Cloud's Agent Platform, and I expected choosing a key to be fully self-service.*

It isn't fully self-service: setting a key or a bucket needs Anthropic's approval. The tool for the job is the data controls API, which Anthropic added in beta on November 24, 2026. It sets the Cloud KMS keys and the Cloud Storage buckets that Enterprise Frontier Safeguards (EFS) uses for your project on Google Cloud's Agent Platform.

For background, EFS is Zero Data Retention for eligible organizations, in which encrypted copies of prompts and responses go to a bucket in your own cloud account. Include the approval step when you schedule a key or bucket change.